Only 2 samples per domain are scored when the Claude Cookbook content moderation notebook runs with its defaults, a choice that holds down the cost of its real API calls. The complete results table covers 22 samples across `ad_creatives`, `product_listings` and `ugc`. Two routes produce it: executing the script `evaluation/run_eval.py`, or setting `RUN_FULL_EVAL=1` in the environment before running the evaluation cell.